**Q: Manual mode, `Artifact` tool allowed, tiny tweak to my artifact's file. Still prompted. Why?**

The approval is for the file edit, which your allow rule doesn't reach. An artifact is a live page Claude Code publishes to claude.ai. In Manual or `acceptEdits` mode, if Claude makes a small change to an artifact's file that it can't edit without your approval, Claude Code asks before publishing that change. A project file in Manual mode is one such file. The prompt appears even when an allow rule covers the `Artifact` tool, since changing the file itself needs your approval.